**Detecting and breaking a long silence from Claude Sonnet 5.5**

Silence can be measured: count back-to-back tool-calling steps with no text and no progress update for the user. At a threshold such as five, the harness adds a reminder following the newest tool results, for example "The user hasn't heard from you in a while: say in a few words what you're doing, then continue." Two or three unanswered attempts are the limit, since repeated harness text there can look like prompt injection to Claude Sonnet 5.5. Sent reminders stay in later requests so the prompt cache and preserved thinking survive. The delivery mechanism is a turn-scoped system message, which is in beta.